Lena, a data engineer, asked Claude Code to start a long export through a connected MCP server, and the job ran in the background. A minute later she spotted the wrong date range in her request and edited the message. She assumed the first export had ended along with the old wording, but she had no way to be sure.

Claude Code 2.1.359 (January 5, 2027) added a warning for this case. When you edit or rewind the message that started a background MCP task, and the task's MCP server doesn't confirm the stop, Claude Code warns that the task may still be running. The warning was added outside the terminal, which is where Lena works. If it appears, she should treat the first export as possibly still active and check on it before she starts a corrected one.